**Q: I want to switch off an MCP server for a bit during a session. That's just temporary, right?**

Not necessarily. In the Python Agent SDK (`claude-agent-sdk`), `ClaudeSDKClient.toggle_mcp_server(server_name, enabled)` turns an MCP (Model Context Protocol) server on or off while the session is running. For a stdio, SSE, or HTTP server, disabling does two things: it takes away that server's tools, and it saves your choice for the project.

```python
await client.toggle_mcp_server("my-server", False)  # disable
await client.toggle_mcp_server("my-server", True)   # enable
```

In this async snippet, `client` is a `ClaudeSDKClient` and `"my-server"` stands for your server's name. `enabled` is a `bool`, and the method returns `None`. If you meant only a short pause, call it again with `True` when you are done.